Meeting summaries appear live in a team-notes product, streamed from Claude through Go. To archive each finished summary, the developer has been stitching fragments together with a `strings.Builder`, which leaves plain text where the rest of the code expects a full message object.

The Anthropic Go SDK can assemble that object during streaming. An empty `anthropic.Message` is declared before the loop, and every event is fed to its `Accumulate` method. With `stream` returned by `client.Messages.NewStreaming`:

```go
message := anthropic.Message{}
for stream.Next() {
	event := stream.Current()
	err := message.Accumulate(event)
	if err != nil {
		panic(err)
	}
}

if stream.Err() != nil {
	panic(stream.Err())
}
```

`Accumulate` returns an error, and that error needs its own check on each event, in addition to `stream.Err()` at the end. The same loop can go on displaying text from each event while `message` is being built.